**Effort and how often the executor asks for advice**

Effort is a setting worth testing together with the advisor tool (`advisor_20260301`, beta on the Claude API), which lets an executor model consult a higher-intelligence advisor model mid-generation. At lower effort, the executor can call the advisor less often. To see what that means in practice, compare effort levels on the models and workload you actually run, and do the comparison both with the advisor and without it.